**Q: Which threads count against the 25-thread cap in Claude Managed Agents? I've got the main agent, subagents, an advisor, and a workflow run.**

Of those four, only the subagents' threads count. A Claude Managed Agents (beta) session can have at most 25 child threads at a time, a child thread being any session thread other than the primary one. For your setup:

- The primary thread doesn't count.
- Subagent threads count, including idle ones.
- Advisor consultation threads are exempt.
- A workflow run's threads are exempt.

Watch the idle case. A subagent thread that has stopped working keeps its place until you archive it, so 20 idle subagent threads leave room for only 5 more child threads. Archiving a thread frees its place under the limit.